When an agent built with Claude Managed Agents (beta) executes a command or edits a file, the work happens inside an isolated workspace called a sandbox; a container is a typical example. Someone has to run that workspace: either Anthropic, in the default cloud option, or you, in the self-hosted option. The resource through which you make this choice of location for tools and code is the environment.